**`terraform import` for `anthropic_beta_telemetry_destination`**

The `anthropic_beta_telemetry_destination` resource in the Anthropic Terraform provider, a public beta, supports import. The resource represents an OpenTelemetry destination, an OTLP/HTTP endpoint that receives spans from the workspaces it covers. With the `terraform import` command, an existing destination is imported by its destination ID:

```shell
terraform import anthropic_beta_telemetry_destination.example_beta_telemetry_destination '<destination_id>'
```

Here `example_beta_telemetry_destination` is a sample resource name, and `<destination_id>` stands for the unique ID of the destination, which has the form `tdst_...`.